`SELF_HOSTED_AGENT_PROXY_HOOKS_DIR` is the absolute path of the hooks folder for Claude Code's self-hosted Agent Proxy, with no default. Two more environment variables limit the request hook. `SELF_HOSTED_AGENT_PROXY_HOOK_TIMEOUT_SEC` sets how long one run may take, in whole seconds from 1 to 240, and defaults to `30`. `SELF_HOSTED_AGENT_PROXY_HOOK_MAX_PROCESSES` sets how many runs may be in progress at the same time, from 1 to 1024, and defaults to `64`.

```bash
export SELF_HOSTED_AGENT_PROXY_HOOKS_DIR=/path/to/hooks
export SELF_HOSTED_AGENT_PROXY_HOOK_TIMEOUT_SEC=30
export SELF_HOSTED_AGENT_PROXY_HOOK_MAX_PROCESSES=64
```